**Invites endpoints in Anthropic's beta organization API**

The Invites endpoints are the part of Anthropic's beta organization API that handles invitations for users to join an organization. All of them live under the path `/v1/organizations/invites`, and together they cover four operations: Create Invite, List Invites, Get Invite and Delete Invite. Two of the operations use the base path directly, while the other two append an `{invite_id}` that identifies a single invite.

```
POST   /v1/organizations/invites               Create Invite
GET    /v1/organizations/invites               List Invites
GET    /v1/organizations/invites/{invite_id}   Get Invite
DELETE /v1/organizations/invites/{invite_id}   Delete Invite
```